**With-arm, without-arm and `Δ`**

The with-arm and the without-arm are the two sets of runs that `claude plugin eval` normally makes for a case when a Claude Code plugin is under test. The with-arm consists of runs with the plugin loaded. The without-arm is the same number of runs with the plugin absent. Both scores appear in the summary and the report, along with `Δ`, calculated as the with-arm score minus the without-arm score. Certain situations, such as passing `--ablation none`, reduce a case to the with-arm alone.